**Listing, downloading and deleting Code Artifacts**

Four jobs on Code Artifacts each have their own endpoint: listing them, downloading one version, downloading the current content, and deleting one permanently. In that order, the endpoints are List Code Artifacts, Download Code Artifact Version Content, Download Code Artifact Content and Delete Code Artifact. All four paths begin with the same prefix:

```
/v1/compliance/apps/code/artifacts
```

Together they make up the Code section of Anthropic's Compliance API.